**Claude Tag routines after their creator leaves**

A routine in Claude Tag, which is recurring work Claude runs on a schedule, does not depend on the continued presence of the person who set it up. It keeps running even if that person leaves the channel or leaves the organization. Anyone still in the channel can pause or stop it, for instance by naming it in a message such as "stop the Friday status."